A Claude Enterprise project tag (beta) has two parts. The tag key is the category that you report on, such as `cost_code`, and claude.ai calls it simply a "tag". The value is the code itself, such as `CC-4410`. One project can carry several project tags, but it holds one value for each tag key. A project could have `cost_code` set to `CC-4410` and `team` set to `research` together.